Before reaching next token prediction or any other core topic, a learner in Claude Academy's "AI Capabilities and Limitations" course meets three introductory lessons. One introduces the course subject ("Intro to AI Capabilities and Limitations"), one addresses the term itself ("What We Mean by AI"), and the third is titled "How AI Gets Its Character". The course outline groups all three under the heading "Getting started".